**What the `resumption-2026-10-08` header is for**

A Claude API request whose `anthropic-beta` header has the value `resumption-2026-10-08` is opting into a beta feature that lets one assistant turn pause and finish across several requests. Two sets of terms govern its use: the Beta Services section of Anthropic's Service Specific Terms, and the agreement that the customer holds with Anthropic (the Commercial Terms of Service, for example). The feature behind that header value is Resumable Messages.